# Incident review: an A/B test that emptied the prompt cache

**Summary.** A tutoring app on the Claude API saw `usage.cache_read_input_tokens` fall to zero in the middle of conversations. The team already sent the `diagnostics` object on every request, so cache diagnostics, the feature that compares a request with the previous one and reports where they diverge, had the answer.

**First finding.** Affected turns returned a `cache_miss_reason` of type `model_changed`. An experiment assigned `claude-opus-5-6` or `claude-sonnet-5-6` per request instead of per conversation. The prompt cache is per-model, so each switch lost the cached prefix. A router or a fallback that picks another model produces the same reason. The team pinned one model for the life of each conversation.

**Sizing the loss.** The reason included `cache_missed_input_tokens`, an estimate of the input tokens that fell after the divergence point. The team ranked conversations by it but kept it out of cost reports, because it is computed from byte lengths before tokenization and can differ from, or occasionally exceed, `usage.input_tokens`.

**Second finding.** After the fix, long sessions began to report `messages_changed`. That type applies when model, system and tools all match but an earlier entry in `messages` was altered, reordered or removed. The app had been dropping its oldest turns all along. The API reports only the earliest divergence, so the model switch had hidden this defect on the turns where both occurred.

**Actions.**
1. Choose the model once per cached conversation.
2. Treat history as append-only, and resend assistant `content` and `tool_result` blocks verbatim, since re-serializing them differently also triggers `messages_changed`.
3. Read the diagnostics again after every fix, in case another divergence sits behind the one just removed.